Underscores where a file name should have had an ampersand, a quote or an emoji can be the result of deliberate renaming by Claude Desktop. When a download or an automatic save went to disk with no save dialog, the app substituted an underscore for characters of that kind. This behavior arrived as a general change in version v18.35363.2, released on 2026-12-04.